# Questions about where Anthropic Interviewer responses can go

These answers apply to people who take part in Anthropic research studies, surveys, or interviews, such as Anthropic Interviewer. They use the term Study Participation Data, which the Supplemental Anthropic Interviewer Privacy Policy gives to participants' responses together with the associated study metadata, account data, and participation metadata.

**What does Anthropic use the data for?**
It may be used to conduct research and for product and model improvement.

**Does that reach as far as model training?**
Yes. Among the purposes that the supplemental policy lists is improving the Services and conducting research including model training.

**Could my responses be published?**
Anthropic may publish, or make available in other ways, findings and responses from its research in aggregated, de-identified, or anonymized form. That covers research into how Anthropic's Services are used as well as AI safety research.

**Can people outside Anthropic receive the data?**
They can. Study Participation Data may be disclosed to the categories of recipients that the main Anthropic Privacy Policy sets out under "How We Disclose Personal Data" / "Recipients".

**Are any recipients named specifically for research data?**
The supplement says that Anthropic may share Study Participation Data with select third parties, and it gives external researchers and journalists as examples.

**Why would Anthropic share with those parties?**
Two reasons are stated: to support open research, and to inform public understanding of these issues.